`google.compute_engine.project_id`, `google.compute_engine.zone`, and `google.compute_engine.instance_name` are extra claims that appear in a Google identity token requested with `format=full` on Google Kubernetes Engine (GKE). In Workload Identity Federation (WIF) for the Claude API, they can scope access to a specific cluster or node pool. Reference them in a federation rule's `condition` matcher, which is a Common Expression Language (CEL) expression, for example:

```text
claims.google.compute_engine.project_id == "my-project"
```